# What Runs, and What Does Not, on Fork Pull Requests to Claude Code Action

Continuous integration (CI) is the set of automated checks that run on a pull request. In anthropics/claude-code-action, the repository for Claude Code Action, the `ci.yml` workflow runs the tests, the type check and the format check. A contributor has scripts for the same three kinds of check: `bun test` runs all tests, `bun run typecheck` type checks the code, and `bun run format:check` checks formatting. A fourth script, `bun run format`, formats the code with Prettier.

A pull request from a fork, a contributor's own copy of the repository, is handled with limits. According to the project's contributing guide, its checks usually start only after a maintainer approves them, and jobs that call Claude are skipped. When the fork's author lacks write access and a maintainer approves the waiting workflows, GitHub supplies those runs with a read-only token and withholds secrets.

The limits extend to comments. Claude Code Action can respond to `@claude` mentions, but in this repository such a mention on a fork's pull request does nothing, since `claude.yml` skips its Claude job. The guide tells maintainers not to get around the skip by pushing the fork's commits to a branch in the repository. Its stated reason concerns trust: after such a push, Claude trusts the commits as the maintainer's own.